# The business-pulse skill on a timeline

The business-pulse skill in Anthropic's Small Business plugin reports on periods both behind and ahead of the day it runs. Several of its data pulls can be placed in time order. The TikTok Ads, Ramp, Expensify and Gusto pulls happen only when those connectors are available.

**The last 7 days and the 7 before them.** TikTok Ads reporting, through `report_integrated_get`, gives ad spend, results and cost per result. Claude compares the last 7 days with the prior 7 and places the figures beside the sales trend.

**The week's card spend.** Ramp's `ramp_get_transactions` is summed for the window, and any single transaction above 500 in the business's currency is called out. Expensify's read-only `Search` also reports card spend and is used to count expenses that have no receipt. The Ramp account balance comes from `ramp_get_ramp_business_account_balance`, another read-only call.

**The current week.** Google Calendar's `list_events`, filtered to this week, feeds the Commitments section of the report. It brings up customer meetings, deadlines and important holds.

**The next 7 days.** The same `list_events` tool provides a forward-looking view, in which anything involving external parties is highlighted.

**The next payroll run.** Gusto's `list_payrolls` / `list_pay_periods` supply the upcoming run's date and expected amount, which the skill describes as "the week's biggest cash commitment."